A draft pull request containing the fix and an incident summary page are what an on-call team receives after a rollback has been approved and carried out. They come later than the rollback and the confirmation of recovery, and the pull request is opened as a draft. Claude Tag posts both when it is handling alerts in an on-call channel with monitoring, paging and the code host connected.